A credential, in Claude API terms, is the thing a request presents so that the API knows who sent it. No request goes without one. The caller it points to might be a person, such as you, or a service account, which is a named identity in your organization that isn't a person. CLI sign-in, for instance, produces a credential that identifies you, while Workload Identity Federation produces one that identifies a service account.